Two lines on a cabinetmaker's bills look odd to her: sales tax on hardware she buys to resell, and a shipping charge for lumber used on one kitchen. Both appear in the coding rules of the ap-processor skill, part of Anthropic's small-business plugin, as categories that routinely go wrong. For sales tax on a resale purchase, Claude flags it, because the owner may be paying tax they are exempt from. For freight on materials for a job, Claude codes it as job cost, together with the materials, because freight parked in overhead hides real job cost. Her lumber shipping goes to the kitchen job beside the lumber, and the tax line is flagged for her. The plugin does not provide tax advice.